An eligible Claude user who wants an empty usage bar before the regular reset arrives has one way to get it through December 24, 2026 at 11:59pm PT. A single action wipes both five-hour and weekly usage, Fable's among them, while the schedule on which limits normally reset stays as it was. That action is the one-time limit reset that comes with the Holiday 2026 usage promotion.